To bill each client for its share of Claude usage, an advertising agency adds up two numbers from every response its copywriting tool receives: the top-level `input_tokens` and `output_tokens`. The totals come out low for long campaigns, which are the chats the tool periodically has Claude summarize.

Those summaries come from on-demand compaction (beta, header `compact-2026-09-04`), where the tool sends the conversation with `"compaction": {"type": "summarize"}` and gets a summary block back. Because Claude writes no reply to such a request, both top-level fields on that response are zero. The tokens spent on summarizing are reported in `usage.iterations`, as the entry named `compaction`.

The agency's ledger should therefore sum across `usage.iterations` for each response and stop treating the top-level fields as the total. With that change, every summarization call is counted in the campaign's consumption.